HTTP 400 is the Claude Managed Agents vault API's response to two kinds of invalid `injection_location` on an `environment_variable` credential. The first is a create or update that would disable both `header` and `body`, since at least one location has to remain enabled. The second is an explicit `null`, whether for the whole object or for either field; omit the value instead. Both of these are rejected:

```json
{ "injection_location": { "header": false, "body": false } }
```

```json
{ "injection_location": null }
```